**I'm new to the Claude Compliance API and want to be careful before I remove anything. If I delete a Code Artifact, I assume only the newest version goes away and the older ones stay around. Is that how it works?**

No, the older versions go too. The "Delete Code Artifact" endpoint in the Claude Compliance API's Apps group permanently deletes the Code Artifact together with all its versions:

```
DELETE /v1/compliance/apps/code/artifacts/{artifact_id}
```

The request identifies the whole Artifact by `artifact_id`, and the path has no version segment. Anthropic's API reference describes the call as "a destructive operation that cannot be undone," so neither the current version nor any earlier one can be restored by reversing it.